`prior-auth-review-skill`, from Anthropic's anthropics/healthcare repository, begins by telling Claude to verify that the CMS Coverage, ICD-10 and NPI MCP connectors are configured. If all three are available, it proceeds silently to the next step. If any is missing, it displays this error and exits:

> "Missing required MCP connectors: [list missing connectors]. This skill requires all three healthcare MCP connectors to function. Please configure the missing connectors and try again. See README Prerequisites for setup instructions."